**Can I do the CA switch for a Claude Enterprise MCP tunnel from whichever Compose host is handy, with whatever OpenSSL is installed?**

Neither choice is free. Switching to a certificate authority (CA) that setup added, after the stored CA was lost, requires OpenSSL 3. On Docker Compose, you do it on the first host, which is the host where setup runs, and work from the install's deployment directory. Added hosts receive a copy of the new server certificate afterward. On Helm, the switch is done in the cluster, and Argo CD or `kubectl apply` installs follow the Helm instructions wherever their tool has none of its own. A research preview tunnel in claude.ai needs release 3.0.0 or later for these steps.